**We'd like to show a long onboarding form after the Claude redirect and finish the login when it's submitted. Any catch?**

The code can expire while the form is open. In Sign in with Claude (beta; endpoints and behavior can change), the callback's `code` works once and expires after 5 minutes. As soon as the `state`, `iss` and `error` checks pass, your back end should send three things to `https://auth.claude.com/v1/oauth/token`: the code, the Proof Key for Code Exchange (PKCE) code verifier stored when the sign-in began, and the client assertion, a short-lived JWT from your identity provider. A public client has no assertion, and an app with a client secret sends `client_secret` instead. The ID token returns in that response to your back end and never travels through the browser.